Nobody at the food-truck booking startup remembers ever configuring an encryption key. Its permit-filing agents use stored credentials on self-hosted Claude Managed Agents 0.14.0, and the upgrade to 0.20.0 is scheduled for the weekend.

Two steps belong on the plan. First, releases after 0.14.0 need an encryption key for the server to start. Supply it in `CMA_STORE__CREDENTIALS_ENCRYPTION_KEY`, which is one of the database settings.

Second, a deployment that had no key before must run this command after the upgrade:

```bash
cma-server reseal
```

Until it runs, the stored credentials don't work. Setting the key gets the server started, and the reseal makes the existing credentials usable again. The key requirement applies to every upgrade from 0.14.0 or earlier, and the reseal applies when there was no earlier key.